A valid key and a well-formed request don't guarantee that a new repository, plugin, credential or domain entry gets into a Claude Tag Bundle, or that a credential or domain entry can be updated. Two properties of the organization also matter in the Claude Tag API, a beta limited to Claude Enterprise organizations. Storing data outside the US produces `503` whenever such a request is sent. Lacking the ability to run Claude's sessions in the cloud produces `403` with `remote_sessions_not_enabled`. Ask your Anthropic account team where your data is stored, or what your organization can change.